Five tools can be integrated with Claude in Microsoft Foundry hosted on Azure to extend an agent: web search, web fetch, tool search, structured outputs, and the MCP connector, through which an agent calls an external tool. Getting all five to run correctly on the first attempt involves a set of setup checks. Those checks, an explanation of how each tool works, and the way to verify a configuration are taught in the on-demand webinar "Claude in Microsoft Foundry: Tool Integrations in Practice."